A freelance developer named Tomás got a clean result from his checker and assumed his plugin catalog was finished. Then he tried to install one of the plugins on his laptop, and the install failed.

The explanation lies in how far the check reaches. In Claude Code, a plugin marketplace is a directory whose `.claude-plugin/marketplace.json` lists plugins and their sources, and `claude plugin validate` reads only files inside that directory. It does not fetch a plugin kept in a separate GitHub repository, so it cannot tell whether the `repo` value is right. A marketplace can therefore pass validation and still fail later, either when someone adds it or when someone installs a plugin from it.

Tomás should treat `claude plugin validate ./my-marketplace` as the first test. The second is adding the marketplace on his own machine and installing plugins from it before anyone else does.